**Settings levels in the Claude Tag Slack workspace data source**

The Anthropic Terraform provider, which is in public beta, has a data source named `anthropic_beta_claude_tag_slack_workspace`. It describes a Slack workspace that an organization has connected, itself or through its Slack Enterprise Grid. Its read-only `settings` attribute holds values such as `guest_policy`, which governs what Claude does in a channel while a Slack guest is in it. Its read-only `sources` attribute records, for each setting, the settings level that the value comes from.

For the guest policy, that record is `sources.guest_policy`. It names the level through six nested attributes, all read-only:

- `default`
- `slack_channel`
- `slack_default`
- `slack_grid_channel`
- `slack_parent_channel`
- `slack_workspace`

The same six names appear under `sources.model`, which gives the level that `model` comes from, and under `sources.instructions`. The latter is a list rather than a single block, because it reports every level that contributes text to `instructions`, broadest first, in the order their text is joined.

The six levels do not all hold data. Under `sources.guest_policy` and `sources.instructions`, neither `default` nor `slack_default` has any nested attribute. The remaining four, for the channel, parent channel, grid channel and workspace, each carry identifiers.

The channel level is a simple case. Within both `sources.guest_policy` and `sources.instructions`, `slack_channel` contains a single read-only string called `slack_channel_id`. It is the channel's identifier, and it begins with `slch_`.